Support engineers for a tax-preparation chatbot want their transcript view to draw a line wherever a different Claude model took over partway through a reply. Their first attempt guessed at the handover from changes in writing style.

The Messages API stream marks it directly. With a server-side fallback, a `fallback` content block appears at each model boundary. It arrives whole, with no `content_block_delta` events, so the viewer needs to catch it through `content_block_start` and `content_block_stop` rather than by waiting for deltas.

Requests that send the `thinking-binding-controls-2026-08-01` beta header have one more detail to track. The `Message` object in `message_start` carries an `input_transformations` array, and after a mid-stream fallback the final `message_delta` event carries that array again with the serving model's entries. The viewer should show those later entries for the model that served the reply.